An analyst supporting a new product keeps pasting fresh numbers into slides, and they are outdated by the time anyone reads them. He wants one place where the figures stay current.

Kevin Martin's claude.com article "How the Claude Code team uses Artifacts" (December 16, 2026) describes a standing dashboard for this. When a product launches, the Data Science team creates a dashboard artifact (an artifact is anything Claude makes for you) with Claude Data. It pulls live data through connectors, so the team can track KPIs and trend lines. The dashboard becomes the team's reference for what it knows about the product, and when the team wants another metric, it asks Claude to add it. The article's sample request for a lasting artifact is:

```
Make an artifact my team can use daily. Pull live data from [connector], and show when the data was last refreshed.
```